**The answer my app stitched together from Managed Agents streaming chunks is shorter than the finished reply. Did I drop text from the middle?**

Not if you joined them correctly. In Claude Managed Agents (beta), live previews send `event_delta` events ahead of the buffered `agent.message`, which is the complete event emitted once the model request finishes. Concatenate each `delta.content.text` in arrival order, keyed by `(event_id, index)`, and the result is guaranteed to be a prefix of `content[index].text` in that buffered message.

A prefix can equal the whole text, but it doesn't have to. The server may shed deltas under load, so what goes missing is the ending. Two things keep the guarantee valid on your side: don't reorder deltas, and keep a separate buffer for each `index`. Show the buffered message's content once it arrives.